Editing the system prompt of a Claude Managed Agent leaves the earlier configuration untouched and produces a fresh one under the same agent ID. This holds for any update that actually alters the agent. The mechanism is versioning: each version of the agent object is immutable, so a change results in a new `version`. A session can name both the agent's `id` and its `version` when it is created.